A job that reads Claude Academy course records repeatedly benefits from an order in which each run can pick up at the last record it read. Putting the oldest change first gives that order, and the Admin API produces it by sorting on `updated_at` in ascending direction. For a Claude Enterprise organization using Anthropic's Python SDK, the enrollments, each one member's record in one course, come from this call:

```python
client = anthropic.Anthropic()
enrollments = client.organization.academy.enrollments.list(
    order_by="updated_at",
    order="asc",
    limit=1000,
)
```